`"cache_control": {"type": "ephemeral"}` marks a text block for prompt caching, and it can be used in requests sent through the Claude Message Batches API. In Python, the marker goes on the large document block of one shared `system` list. Every request passes that same list as `system=shared_system`, and only the user question in `messages` changes.

```python
shared_system = [
    {"type": "text", "text": "You are a literary analyst."},
    {"type": "text", "text": large_document_text,
     "cache_control": {"type": "ephemeral"}},
]

message_batch = client.messages.batches.create(
    requests=[
        Request(
            custom_id=f"analysis-{i}",
            params=MessageCreateParamsNonStreaming(
                model="claude-opus-5-6",
                max_tokens=16000,
                system=shared_system,
                messages=[{"role": "user", "content": question}]
            )
        )
        for i, question in enumerate(questions)
    ]
)
```